**Q: A colleague insists that adding tools by reference only works with `mid-conversation-tool-changes-2026-07-01`, so we must keep both headers. True?**

Not when the request already sends `inline-tools-2026-09-15`. That Claude API beta header covers both ways of changing tools through an appended `role: "system"` message. One is by value, where a `tool_addition` block carries the whole definition. The other is by reference, such as showing a tool that was declared in `tools` with `defer_loading: true` or withdrawing one with `tool_removal`. A request with `inline-tools-2026-09-15` therefore has no need for `mid-conversation-tool-changes-2026-07-01` as well. The placement rules for the messages are the same under both betas.